**Forking a session while preserving message UUIDs**

When a TypeScript Agent SDK application forks a session and needs every message to retain its UUID, `forkSession()` is not the function to reach for. The alternative writes the transcript into a writable stream supplied by the application, and its name is `copyTranscriptForFork()`. Bringing the subagents' transcripts over from the original session to the fork is a separate job, handled by `copySubagentsForFork()`. Both of these are alpha, and neither is available before Agent SDK v0.3.354.